Lena, a researcher crunching years of weather readings, allowed her query ten minutes. After about 45 seconds the call came back without rows, and she assumes her limit was ignored.

Two separate clocks are involved, according to the Snowflake SQL API v2 reference in the snowflake-api skill of Anthropic's claude-tag-plugins repository. `POST /api/v2/statements` blocks for a fixed window of about 45 seconds and then falls back to `202`, meaning the statement is still running. The body field `timeout` is independent of that window:

```json
{
  "statement": "SELECT ...",
  "timeout": 600
}
```

`timeout` is the maximum statement execution time in seconds, and a statement that exceeds it is cancelled with `408`. It defaults to the account's `STATEMENT_TIMEOUT_IN_SECONDS`, and `0` means the maximum, 604800 seconds. Lena's query is still working, so she polls `GET /api/v2/statements/{handle}` for the result.